**Quick one: do OpenTelemetry spans from Claude Managed Agents sessions have the same zero data retention status as spans from Messages API calls?**

They don't. A span inherits its zero data retention (ZDR) eligibility from the feature that produced it. OpenTelemetry API tracing is ZDR eligible on `/v1/messages`, with restrictions that apply to Covered Models. Claude Managed Agents isn't eligible for ZDR, so the spans from its sessions aren't either, even though tracing itself is available for both APIs.

Eligibility also says nothing about the copy that your observability platform keeps. Once the Claude API delivers spans, the service that you chose holds them outside Anthropic, under its own retention and access controls.